**Commercial Terms of Service and the Claude Agent SDK**

Anthropic's Commercial Terms of Service govern use of the Claude Agent SDK. They also apply when the SDK powers products and services that you make available to your own customers and end users. One exception exists: to the extent that a specific component or dependency is covered by a different license, as indicated in that component's LICENSE file, it falls outside these terms.